**Q: Did Claude Code 2.1.300 change how any of its skills behave? I mostly use the API one and the one for building plugins.**

A: Both were updated in Claude Code 2.1.300. The `claude-api` skill now leaves Managed Agents sessions in place unless you ask to archive or delete them, so cleanup happens only on your request.

The built-in `plugin-authoring` skill got improved mod sharing, with two safeguards. Claude scans a mod's files for keys before opening them, and it asks before scanning a folder that is outside the project.